Managing a linked customer in the Claude Platform OAuth beta involves two IDs that you store when the customer links. One identifies the entry that you made in your own organization to represent the customer: the user profile, with an ID starting `uprof_`. The other identifies the record produced by linking, which joins the customer's Claude organization to that profile. This second record is called a connection, and its `connection_id` starts with `ocon_`.